Out of long habit, Yusuf builds after every change. Watching a batch of his accounting system's files get translated, he is surprised that the instructions never call for a build, and he suspects an oversight.

The omission is intentional. The Claude Code Migration Kit's translation kickoff prompt, `prompts/04-translation-kickoff.md`, tells Claude: "Don't run the compiler — it grades everything next step". Step 3 produces translated, reviewed and fixed files, and compilation judges them all in the step that follows.

One exception exists. If Step 4 has dissolved into the translation loop, as the kit's README describes under Step 4, then §0 of the rulebook names a cheap in-loop referee, a check used during translation itself. The rulebook is the migration's `RULEBOOK.md`. Unless Yusuf's migration has dissolved Step 4 this way, the compiler stays off until translation is over.